A schema constraint that the Claude API does not support gets rejected locally when you use class-based structured outputs (schema-following JSON responses) in the Java SDK. Developers coming from the TypeScript, C#, Go or PHP helpers may expect the schema to be transformed, since those helpers do that. Java runs local validation on the JSON schema in place of a transformation. The schema being checked is the one derived from the class handed to the builder's `outputConfig()`, for example `.outputConfig(ContactInfo.class)`.